**What do I type to get the estate brief going?**

The estate-and-tax-brief skill in Anthropic's Claude for Financial Advisors plugin lists the phrases that trigger it. Three simply name the deliverable: "estate brief", "estate meeting brief" and "estate and tax brief". Four others are requests or questions about a particular client: "estate plan review for [client]", "check [client]'s trust funding", "are [client]'s beneficiaries up to date" and "does [client]'s estate plan match their accounts". In those four, [client] stands for the client's name. The skill requires a household name, so if you use a short phrase such as "estate brief" without one, it tells Claude to ask for the name before doing anything else.